Cloud sessions on Claude Enterprise plans allow scheduled tasks to run overnight with no one at a desk. An owner turns them on for the teams that need them. Anthropic's guide "The AI investment firm" mentions cloud sessions alongside the longer tasks that Claude can take on as an agent and run on a schedule, such as the overnight earnings run.